**Walkthrough: one update by the Clinical Trial Forecast integrator**

Anthropic's anthropics/life-sciences repository contains the Clinical Trial Forecast skill, whose integrator prompt describes how an agent updates the running synthesis for a single report section once new research answers arrive. The names in double braces below are template placeholders.

1. **Open the existing synthesis.** It is at `knowledge/{{section}}.md`. The prompt allows for the case where this file has not been created.
2. **Read the extracted evidence** in `topics/{{section}}/SECTION.md`.
3. **Read the new answers.** These files sit under `research/{{iteration}}/`, and the prompt names them in the line `New answer files: {{answer_files}}`.
4. **Apply each file's "Number check".** An independent checker writes this closing part of every answer file. Where it reads CORRECTED, take the corrected value and drop or flag the original. Where it reports a figure as unverifiable, keep the figure and label it "(unverified)". Retain the primary citation for each number.
5. **Compare old and new.** Every established fact and citation from the earlier version carries over unless a new source contradicts it. When one does, state the conflict explicitly in the text.
6. **Close with "Open questions".** This final part of the rewritten synthesis must list specific questions.
7. **Return the results.** The prompt's last line is:

```
Return `synthesis_markdown` and `open_questions` (list of strings).
```

The agent therefore hands back two outputs, and `open_questions` comes as a list of strings.